**Q: I'm not a lawyer, but I've been asked to get an AI policy started with the policy-starter skill from Anthropic's claude-for-legal repository. I gather the draft will tell me to take it to an attorney first?**

It will, provided that the Role under `## Who's using this` in the practice profile, the ai-governance-legal plugin's configuration file, is set to Non-lawyer. In that case the skill adds a line under the draft's header. The line addresses anyone who is not a licensed attorney, solicitor, barrister or other authorised legal professional in their jurisdiction and tells them to bring the draft to their attorney contact, named from the practice profile, before using any of it. It ends: "This is a starting draft for their review, not a policy you can adopt."